Should key administrators or key users be ticked while creating an AWS KMS key for Claude in the console? No, and nothing is added under **Other AWS accounts** either. The policy written for customer-managed encryption keys (CMEK) already covers admin control for the AWS account and the access Anthropic needs. That policy replaces the wizard's entire policy at the **Edit key policy** step. Once the key exists, open it in **Customer managed keys** and copy the ARN, which the person adding the key in Claude requires.